# How Claude loads an Agent Skill's files

An Agent Skill is a directory that holds a `SKILL.md` instruction file along with optional reference files and scripts. Skills run inside a code execution environment that gives Claude filesystem access, bash commands and the ability to execute code. Content reaches the context window in stages, and each stage has a different token cost.

At startup, Claude receives only metadata: the `name` and `description` from every Skill's YAML frontmatter go into the system prompt. After that, files are read on demand. Claude opens `SKILL.md` and any other file through bash Read tools when a task calls for it.

Reference files, data and documentation cost no context tokens until the moment they are read. An author can therefore ship complete API documentation, extensive examples and large datasets inside a Skill without paying for them up front.

Scripts are cheaper still. When Claude runs a utility script through bash, its full contents are not loaded into context, and only its output consumes tokens.

Consider a Skill laid out like this:

```text
bigquery-skill/
  SKILL.md          (overview, points to reference files)
  reference/
    finance.md      (revenue metrics)
    sales.md        (pipeline data)
    product.md      (usage analytics)
```

A user asks about revenue. Claude reads `SKILL.md`, finds the pointer to `reference/finance.md`, and calls bash to read that one file. Both `sales.md` and `product.md` stay on disk at zero context tokens until a later request needs them. Loading only what each task requires is called progressive disclosure, and the filesystem-based model is what makes it possible.